Internal notes about how high Curative's contracting agent Gwen could go once reached healthcare providers, because Gwen copied them in. The health insurer responded by adding a check that reads each of Gwen's communications ahead of sending. Anything it blocks is sent back along with an explanation, which lets Gwen revise the message and make another attempt. This checking agent is called the judge, and Curative runs it on Claude Haiku.